**The Claude Code plugin cache directory**

```text
cache/<marketplace>/<plugin>/<version>/
```

This directory, under the plugins root (`~/.claude/plugins` unless you set `CLAUDE_CODE_PLUGIN_CACHE_DIR`), holds Claude Code's copy of a marketplace plugin. Every marketplace plugin that doesn't load in place is copied here at install, and Claude Code loads the copy. Only the plugin directory itself is copied. A script in the copied plugin that reads a path above the plugin root, such as `../shared`, doesn't find those files.